A developer who is asked to deploy Claude Managed Agents on the company's own servers needs access before anything else. If the developer belongs to a Claude Console organization that holds access, signing in to the Claude Console and selecting that organization is the step to take. Without such an organization, the request for self-hosted Claude Managed Agents goes to the Anthropic account team.